**How does session status relate to workflow run status? I can't work out the mapping.**

In Claude Managed Agents (beta), it depends on what state the session's open dynamic workflow runs are in.

- **A run is running:** the session stays `running`, even at moments when none of the run's threads is working. The single idle that can appear is one with `requires_action`, meaning no thread is working and one is waiting on your client.
- **Every open run is idle:** idle runs don't hold the session at `running`, so it can report `idle`. That happens at the budget (with `budget_reached`) or after an interrupt.

The second case trips people up: an `idle` session can still have open runs that are merely paused, so `idle` alone doesn't tell you the runs are over.